**How do I stop a stuck MCP server from stalling my agent's tool call?**

*Now and then our internal server just never answers. The Python worker in our self-hosted sandbox forwards the call and then sits there.*

Give the worker's MCP (Model Context Protocol) client session a timeout. In Claude Managed Agents (beta), that converts a hung call to a wrapped MCP tool into an error result, so the call fails faster and more clearly. In Python, pass `read_timeout_seconds` when you build the `ClientSession`:

```python
from datetime import timedelta
from mcp import ClientSession

ClientSession(read, write, read_timeout_seconds=timedelta(seconds=60))
```

Here `read` and `write` come from `streamable_http_client(MCP_SERVER_URL)`, and the session is opened with `async with` at worker startup. The value is a `timedelta`, 60 seconds in this example.